To see the calls reaching an encryption key that you attached to a workspace on Claude Platform on AWS, look on the AWS side. Once a key set up through CMEK (customer-managed encryption keys) takes effect for its workspace, calls to that AWS KMS key are logged. The service holding that record is CloudTrail.